The `(scope, period)` pair identifies a spend limit in the Claude Enterprise Spend Limits API. The `scope` half names what the limit is attached to, for example `{"type": "user", "user_id": "user_01AbCdEfGh"}`. The `period` half is the recurring window during which the limit is enforced and at whose end spend resets. With `monthly` as the only supported period, a limit might be described as that user's monthly limit. Code should nonetheless treat `period` as an open set.